**`NewBetaSystemMessage` block arguments in the Claude API Go SDK v2**

`NewBetaSystemMessage` takes blocks of type `BetaSystemMessageParamContentUnion` in v2 of the Go SDK (API version `2026-10-21`). That union holds `text`, `tool_addition`, and `tool_removal` blocks, and `BetaSystemMessageParam.Content` is a slice of it. A text block for this function is therefore written differently:

```go
// Before
anthropic.NewBetaTextBlock("Be brief.")

// After
anthropic.BetaSystemMessageParamContentUnion{OfText: &anthropic.BetaTextBlockParam{Text: "Be brief."}}
```

The non-beta `SystemMessageParam.Content` is a `[]TextBlockParam`.